**Do I choose the hostname for my MCP tunnel, or look it up somewhere? What does it look like?**

You look it up. An MCP tunnel on Claude Platform (research preview) has a domain shaped like `abcd1234.tunnel.anthropic.com`, and the Docker Compose install keeps it in the shell variable `TUNNEL_DOMAIN` for later steps such as writing the proxy config.

With programmatic access, read it from the `data/` directory once the setup component has run, and print it to check:

```bash
export TUNNEL_DOMAIN=$(sudo cat data/tunnel-domain)
echo "$TUNNEL_DOMAIN"
```

In the manual flow, which has no setup component, open the tunnel detail page in the Claude Console, copy the **Domain** field, and export that value as `TUNNEL_DOMAIN` yourself.